# Troubleshooting `server.json` before publishing to the MCP Registry

`server.json` is the metadata file that describes a Model Context Protocol (MCP) server to the MCP Registry, currently in preview. The entries below cover common problems with it and the `mcp-publisher` CLI commands that help.

**The description fails validation.** Count its characters. The Registry accepts at most 100 in the `description` field, and a longer one is rejected. Shorten it to a statement of what the server does.

**The server name differs between files.** For a server packaged on npm, two values must be identical: `mcpName` in `package.json` and `name` in `server.json`.

```json
"mcpName": "io.github.my-username/weather"
```

```json
"name": "io.github.my-username/weather"
```

The first line belongs in `package.json` and the second in `server.json`. The message "Registry validation failed for package" means you should make sure that the package includes its ownership-verification marker, which for npm is `mcpName`.

**The file lists a package that doesn't exist.** A remote-only server is one available solely at a public remote endpoint. Even for such a server, `mcp-publisher init` produces a `packages` entry. Swap the `packages` array for a `remotes` array:

```json
"remotes": [
  { "type": "streamable-http", "url": "https://weather.example.com/mcp" }
]
```

**You want to check an edit without releasing it.** Run `mcp-publisher validate`, which validates `server.json` without publishing. The CLI has five other commands: `init` creates the template, `login` authenticates with the registry, `logout` clears saved authentication, `publish` sends `server.json` to the registry, and `status` updates the status of a server version.